`mcp_connection_failed_error` covers the cases in which a Claude Managed Agents (beta) session could not reach a Model Context Protocol (MCP) server: a network error, a timeout, or an HTTP failure unrelated to authentication. It arrives as the error type of a `session.error` event. The type has a second meaning as well. Sessions report it when the organization has turned off the MCP connector in the Claude Console, a setting that is not available on Amazon Bedrock.